Claude Fable 5 posted the biggest accuracy gain that the research team at Hebbia, a maker of research and diligence software for finance, had recorded, according to a claude.com article of July 13, 2026. The model was run on two Hebbia tests: one on question answering and citation finding over financial documents, and one on open-ended analysis through Hebbia's agent system. It cleared both by the widest margin that Hebbia researcher Joe Renner had measured.